Two engineers building a museum audio-guide writer are filling in a comparison sheet for Claude Opus 5.6 and Claude Sonnet 5.6. One row asks whether either model sets conditions on how long request data is kept, and they are about to enter the same answer in both columns.

The answers differ. Claude Opus 5.6 requires 30-day data retention. The one exception is an organization that Anthropic has authorized to use the model with zero data retention.

Claude Sonnet 5.6 does not carry this requirement. It shares the other changes that came with Claude Opus 5.6, and data retention is the item that does not apply to it. The sheet should therefore read "30 days, unless Anthropic has authorized zero data retention for this model" under Claude Opus 5.6 and "no retention requirement" under Claude Sonnet 5.6.